**Team-by-Team Inventory: Claude Inside Section**

Section, an AI workforce transformation company, rolled out Claude for teams to its 25-person staff after a board-preparation experiment in August 2023. Anthropic's customer case study lists how different groups put it to work.

**Operations, the starting point.** Before the experiment, most of the AI use cases shared inside Section came from the operations team and involved automating slow processes. COO Taylor Malmsheimer called them great, but said the experiment gave the leaders a different realization: "My God, this can be a partner in developing that IP, in this thinking and preparation." IP here means intellectual property.

**Marketing.** This team built a "voice of the customer" repository in Claude Projects by uploading survey data and market research. It works with Claude to hone Section's positioning and its ideal customer profile.

**Education.** For live lectures in Section's bootcamp programs, the education team uses Claude to develop the framework and flow of presentation decks.

**Leadership.** Section's leaders treat Claude as a strategic thought partner and ask it for feedback on new initiatives and strategic plans.

**Cost and estimated return.** AI accounts for the 25 people, Claude among them, cost Section about $20K per year. With half the team already getting a 10% productivity gain, the company estimated annual savings of $150-200K, which it equated to 1-2 headcount. Malmsheimer summed up the company's reliance on Claude by saying, "If I took it away, there would be a clear impact on our productivity and efficiency."